An open-source volunteer who spends her weekends on developer tools wants to know which parts of a machine-produced codebase are left entirely to humans. She plans to add a demonstration script and would like to work where an automated rewrite will never touch her file.

In anthropics/anthropic-sdk-typescript, the repository of the Anthropic SDK for TypeScript, most of the code comes from a generator. Its CONTRIBUTING.md names two directories whose contents the generator will never modify: `src/lib/` and `examples/`. Elsewhere, manual changes persist between generations but may cause merge conflicts with the generator's changes. For `examples/`, the guide adds that all files there can be freely edited or added to. Her demonstration script belongs in `examples/`, where she can create a new file or change an existing one without the generator altering it.